Two models can contribute tokens to one Claude API request, for example Claude Opus 5.5 running the work while a Claude Fable 5.1 advisor is consulted through the beta advisor tool. Pricing that request from the top-level `usage` numbers leaves tokens out, and turning on compaction has the same effect. The complete record is `usage.iterations`: total the cost over its entries, charging every `advisor_message` entry at what the advisor model costs (Claude Fable 5.1's rates in this example).